**`onStartBOError` and `onBOEndTimerUpdated`**

`onStartBOError` and `onBOEndTimerUpdated` are callbacks on `IBOAdminEvent`, the Admin-role listener for breakout rooms in the Zoom Windows Meeting SDK, which also handles help requests. `onStartBOError` receives a `BOControllerError` code for an error in starting the rooms. `onBOEndTimerUpdated` receives an int, `remaining`, giving the seconds left on the breakout room timer, along with the bool `isTimesUpNotice`. The Zoom plugin example in Anthropic's knowledge-work-plugins repository logs the code and the seconds.

```cpp
void onStartBOError(BOControllerError errCode) override {
    std::cerr << "[BO] Start error: " << errCode << std::endl;
}

void onBOEndTimerUpdated(int remaining, bool isTimesUpNotice) override {
    std::cout << "[BO] Timer: " << remaining << " seconds remaining" << std::endl;
}
```